**`CLAUDE_CODE_WEBFETCH_SILENCE_MS`**

This Claude Code environment variable takes a time in milliseconds. It is the setting to raise when Claude Code reports `No data for <n>s. The site or this network isn't answering.` and the site is slow. The `<n>` in the message counts seconds, whereas the variable counts milliseconds, so convert when choosing a longer time. As an illustration, 120 seconds is written like this:

```bash
export CLAUDE_CODE_WEBFETCH_SILENCE_MS=120000
```